Before revising the prompt or tools of a Claude Managed Agents (beta) agent, check how the agent is managed. For one synced from a file by the `ant apply` CLI command, make the change in the file and run `ant apply` again, since the next sync refuses to run after an update made outside the files. Any other agent should be changed in place, without creating a new one, by calling `POST /v1/agents/{id}`.